Reviewing only the terms of the SaaS tool an organization signed up for leaves the lower layers of its AI stack unchecked. Four questions bring those layers out: what the tool uses under the hood, whether it is built on a cloud AI service, whether it reaches a model provider directly or by way of a gateway, and whether a hosted knowledge base is involved. Claude is directed to ask them, and then to read the terms at every layer, by the `vendor-ai-review` skill in Anthropic's claude-for-legal repository.